Two plugins in Marcus's marketplace live outside its repository: one in a private GitHub repository that he can open in his browser, and one on a different host. His pre-check says the first cannot be found and gives no verdict on the second.

Both results are expected from Validate Plugin Marketplace Repository (`POST /v1/organizations/plugin_marketplaces/validate_repository`), which checks whether a marketplace in a public GitHub repository would synchronize into claude.ai. The endpoint fetches plugin sources outside the marketplace anonymously from GitHub, so a private source is reported as not found or as needing a GitHub sign-in. A source on any other host is not fetched at all during validation, and the report notes that it will be checked when the marketplace actually synchronizes.

This Plugins API endpoint is for Claude Enterprise organizations only. Claude Platform (Claude Console) organizations and organizations with HIPAA readiness enabled do not have it.